A developer setting up raw audio for the Zoom Video SDK on Linux may not know whether PulseAudio is already running. The Zoom plugin for Claude (anthropics/knowledge-work-plugins repository) handles both cases with a single line, which leaves a running instance alone and launches PulseAudio only when the check finds that it is not running:

```bash
pulseaudio --check || pulseaudio --start
```